**Building the Linux managed file for Claude Desktop on 3P without writing JSON by hand**

An administrator can assemble settings in the in-app configuration window and reuse them as the managed file on Linux. Update Claude Desktop on the device beforehand, since older versions refuse the exported file. The export must be left unedited, apart from setting up `sshHostProgramsPreinstalled`, where the keys are added at their nested positions. Its destination is `/etc/claude-desktop/managed-settings.json`. To produce the file in Claude Desktop on third-party (3P), click **Export** and choose **JSON config**.